No beta header is needed to give Claude a sandbox through a current version of the code execution tool. A Claude API request with the tool type `code_execution_20250825`, `code_execution_20260120` or `code_execution_20260521` works without one. Older integrations may still carry a header from the Python-only legacy version `code_execution_20250522`, which used the beta header value `code-execution-2025-05-22`.